Sometimes a Messages API call is processed without any error, yet Claude has declined the request. The suggested reaction is to look at `stop_details` in the response and then send the request to a different, fallback model. One exception applies: with Resumable Messages (beta, for turns that run across multiple requests) switched on, that feature's procedure governs. The trigger for this branch of the application's code is `stop_reason: "refusal"`.